The last stage of a freelance bookkeeping tool is always the same: mail the client. Its developer gives Claude three tools, `get_order_info`, `send_email` and `create_invoice`, and at that stage sometimes gets a second invoice or a chatty draft instead of a sent message.

Naming the tool in the Claude Messages API's `tool_choice` parameter removes the other outcomes:

```json
{"type": "tool", "name": "send_email"}
```

Claude must now call `send_email`. Calling `get_order_info` or `create_invoice` is not allowed, and neither is answering without a call. The response begins with the `tool_use` block, with no explanation before it.

The `tool` type is a form of forced tool use, which some models reject. It returns a 400 error on Claude Fable 5.2 and 5.1, Claude Mythos 5.2 and 5.1, Claude Opus 5.6 and 5.5, and Claude Sonnet 5.6 and 5.5. Other models, such as Claude Opus 5, accept it, except with manual extended thinking.